**Standard Agent**

Standard Agent is the middle length tier for agent system prompts in plugin-dev's system prompt design guide (`system-prompt-design.md`, agent-development skill). The guide sizes it at about 1,000-2,000 words and lists what such a prompt includes:

- a detailed role and expertise
- 5-8 responsibilities
- 8-12 process steps
- quality standards
- an output format
- 3-5 edge cases